**We're on Amazon Bedrock and I've been hunting for the switch that shuts off MCP org-wide. A colleague at another company says it exists. Where is it hiding?**

You won't find it on Bedrock. The switch your colleague means is a Claude Console setting that turns off the MCP connector, the part of Claude Managed Agents (beta) that links agents to Model Context Protocol servers. Amazon Bedrock does not offer that Console setting.

Where the setting is available, it applies to the organization as a whole, and an organization admin is the one who flips it. Its effects land on Managed Agents sessions that use MCP servers: creating a session for an agent with MCP servers fails, and sessions already running lose their MCP tools.